**OTLP endpoint in the Enterprise Admin Console**

**OTLP endpoint** is the Enterprise Admin Console field that points Claude Code in the terminal at the organization's OpenTelemetry collector. If an admin fills it in, Claude Code sends OpenTelemetry data from the developer's computer directly to that collector. The data doesn't pass through Anthropic. This export comes in addition to Claude Code's own telemetry, such as the usage metrics that the sign-in sends.